**Which key does `cma-server-admin` use? Same one as my app?**

Yes, it is the same kind of credential: the server API key. In self-hosted Claude Managed Agents, where your organization runs the server (`cma-server`) itself, that key authenticates requests made to your server. Three kinds of callers hold it: your own applications, the `ant` CLI, and `cma-server-admin`, the admin CLI that creates environments and their environment keys.

Keep it distinct from the two other credentials in a deployment. Workers that poll for work carry an environment key, and the server carries an inference credential for the model calls it makes.